# Questions about platform clients in the Anthropic Python SDK

These answers come from `CLAUDE.md`, the contributor guide in anthropics/anthropic-sdk-python. Platform clients include `AnthropicAWS`, `AnthropicFoundry` and `AnthropicGoogleCloud`.

**Why doesn't `AnthropicFoundry` use the first-party credential chain when it subclasses `Anthropic`?**
It has its own auth, as do `AnthropicAWS` and `AnthropicGoogleCloud`. The function `_is_base_client()` is what keeps these three subclasses off the first-party chain.

**How does a platform client keep its auth when it is copied?**
Each one overrides `copy()` and constructs the new instance with `self.__class__(...)`. It also sets `with_options = copy`, so both names refer to the same override.

**Is calling the parent's method acceptable?**
Yes. `super().copy(...)` does the same thing as `self.__class__(...)`, and `AnthropicAWS` is written that way.

**I am only adding a constructor argument to an existing client. Does `copy()` matter?**
It does. The guide requires the same treatment for a new constructor argument as for a brand-new client.

**Where do beta values go on Bedrock?**
Beta features are requested through the `anthropic-beta` header, and Bedrock copies that value into the request body. The spelling changes on the way: the header is `anthropic-beta` with a hyphen, and the body field is `anthropic_beta` with an underscore.